The `anthropic_beta_telemetry_destination` data source in the Anthropic Terraform provider takes two arguments. `destination_id` is required; it is a String holding the ID of the OpenTelemetry destination, in the form `tdst_...`. `betas` is optional; it is a List of String whose values are sent in the `anthropic-beta` header, in addition to the `betas` set on the provider. A minimal block sets only the ID:

```hcl
data "anthropic_beta_telemetry_destination" "example" {
  destination_id = "tdst_..."
}
```